**Q: Is there a dedicated client class per cloud in the Anthropic Java SDK, something like a Vertex client and a Bedrock client?**

The SDK varies the backend rather than the client. You keep using `AnthropicOkHttpClient.builder()` and call `.backend()` on it with the platform's `Backend` implementation, such as `VertexBackend`, `BedrockBackend`, `FoundryBackend` or `AwsBackend` (the last is in beta). For Claude Models on Google Cloud (Google managed):

```java
AnthropicClient client = AnthropicOkHttpClient.builder()
    .backend(VertexBackend.fromEnv())
    .build();
```

Each backend comes from its own platform artifact, in this case `com.anthropic:anthropic-java-vertex`. Leave the base `anthropic-java` dependency in your build when you add it. The base artifact provides `AnthropicOkHttpClient`, so the platform artifact sits next to it and does not replace it.